**Q: I'm new to MCP and nervous about building on something that no longer exists. Has anything been taken out under the deprecation policy yet, and how would I find out?**

As of revision `2026-07-28` of the Model Context Protocol (MCP) specification, no features have been removed under the feature lifecycle and deprecation policy (SEP-2596). Six features are Deprecated, meaning still in the specification but scheduled for removal, and new implementations SHOULD NOT adopt those.

To track removals, check the specification's Deprecated Features registry, which has a Deprecated section and a Removed section. When a Deprecated feature is removed, its row moves to the Removed section, together with a link to the changelog entry that records the removal. In revision `2026-07-28` that section holds no features.